**I'm writing my own parser for the Managed Agents event stream. Is it just one JSON object per line?**

It is SSE (server-sent events), so each message has two labelled lines. In Claude Managed Agents (beta header `managed-agents-2026-04-01`), `GET /v1/sessions/$SESSION_ID/events/stream` sends an `event:` line that names the event type, followed by a `data:` line that holds the JSON:

```
event: session.status_running
data: {"type":"session.status_running","id":"sevt_...","processed_at":"..."}
```

Strip the `data:` label before parsing. The JSON contains `type`, which repeats the name on the `event:` line, an `id` beginning with `sevt_`, and `processed_at`. Particular event types add their own fields: `agent.message` has `content`, and `session.status_idle` has `stop_reason`. Keep the `id` values, because replies such as `user.tool_confirmation` point back to an earlier event by its ID.